**Q: Can I switch on automatic prompt caching in the first Messages API call and drop the setting after that?**

No. The API doesn't remember settings from earlier requests, so the field has to be in every request. For automatic caching in the Python SDK, pass `cache_control` to `messages.create()` next to `model` and `messages` instead of putting it on one message:

```python
cache_control={"type": "ephemeral"}
```

The API then places the cache marker, the point where the cached text ends, at the end of each request. The marker moves forward as the conversation grows, which keeps the newest messages cached. One exception applies: Amazon Bedrock (`bedrock-runtime`) returns a 400 error for this top-level field on models without automatic caching there.